A developer maintains his company's plugin marketplace for a third-party (3P) deployment of Claude Desktop. The marketplace sets `metadata.pluginRoot` to the folder that holds its plugins, and each plugin's `source` gives only a short folder name. After an update, those plugins no longer load.

Claude Desktop v19.9903.0 (2026-12-10) changed the rule for marketplaces that set `metadata.pluginRoot`. A plugin stored there loads only if its `source` meets two conditions: it starts with `./`, and it gives the plugin's full path from the marketplace's root. Other entries had to be corrected before computers updated.

Suppose that a plugin lives in a folder `reports` inside a folder `plugins` at the marketplace's root. A `source` of `reports` fails both conditions, while `./plugins/reports` meets them. The developer rewrites every such entry in that form.